**Directory submission review for Claude plugins**

Submission review is the check that Anthropic performs on each entry sent to its directory at claude.ai/directory, the catalog inside Claude for plugins and connectors. The check happens before a submission is listed. There is no partner program that a developer has to apply to first, so a plugin can be submitted as soon as it is ready.